Someone using Claude on web or desktop who wants to take over the browser first needs to open it. The control to look for is the side panel icon on the browser's card in the chat or task, identifiable by the tooltip "Open browser in side panel." Selecting the icon opens the cloud browser, a beta browser hosted on Anthropic's servers that is gradually reaching Pro, Max, and Ultra plans.